# How to turn on Claude Code channels for an organization and allow only Telegram

A channel plugin pushes messages into Claude Code sessions. Two settings govern channels for an organization, and both can be set only in managed settings, the settings that the organization deploys.

**Step 1: open the gate.** The Boolean `channelsEnabled` allows channels when it is `true`. You need it on claude.ai Team and Enterprise plans and on Anthropic Console accounts with managed settings, because channels are blocked there while the key is unset. Pro, Max and Ultra plans, and Console accounts without managed settings, allow channels by default. A value of `false` behaves the same as unset.

**Step 2: choose the plugins.** While `allowedChannelPlugins` is unset, Claude Code uses the default Anthropic allowlist. Once you set it, your list is used in place of that default. The list has an effect only after channels pass the gate from step 1.

**Step 3: deploy both keys.** This `managed-settings.json` enables channels and permits only the Telegram plugin from the official Anthropic marketplace:

```json
{
  "channelsEnabled": true,
  "allowedChannelPlugins": [
    { "marketplace": "claude-plugins-official", "plugin": "telegram" }
  ]
}
```

**Step 4: check the entry format against your installed versions.** Each entry is an object with `marketplace` and `plugin` strings. A shorter `"plugin@marketplace"` string, here `"telegram@claude-plugins-official"`, is treated as the equivalent object on Claude Code v2.1.267 or later. Earlier versions reject the whole `allowedChannelPlugins` value when it contains one such string, so keep the object form if any machine runs an older version.